**Who does what in a Claude pilot**

*Claude pilot kicks off soon. Admin tasks vs. champion tasks?*

The Pilot (Phase 1 of a rollout) exists to validate your configuration and generate first proof points.

Admins and AI transformation teams recruit 1–2 champions per pilot department. They enable the initial connectors org-wide, sequencing security review by risk tier; read-only first is common. They set the initial governance posture for skill and plugin sharing, define 2–3 success metrics upfront with feedback loops (pulse survey, dashboard review, escalation paths), and announce the launch to the pilot group.

Champions, the power users who drive peer adoption, install and try Anthropic's pre-built function plugins for their department, build 2–3 starter skills for their own work, and report what's working or blocked in the champions channel.